For building data integrations on the Versori platform, the Claude marketplace on claude.com lists a plugin that supplies skills for the job. Those skills cover work done with the platform together with the software development kit called versori-run. Versori itself is the maker of the plugin, which appears in the marketplace under the name Versori Skills.